**The Loops breakdown in `/usage`**

The Loops breakdown is a part of Claude Code's `/usage` display, added in version 2.1.243. For each loop it shows the run count, total tokens, tokens per run and last run, so that runaway or chatty `/loop` tasks are easy to spot. The same release improved `/loop` output: consecutive wake-ups where Claude has nothing to do fold into a single terminal line instead of each one being printed.